The preserved-thinking prefix check on the Claude API tolerates five kinds of formatting difference when it tests whether the conversation before a replayed thinking block has changed. Content may be a string or a single text block with the same text. A text block may gain or lose leading or trailing whitespace. Whitespace-only text blocks are ignored, as is JSON key order, and `1` equals `1.0`. For example, these two objects compare as the same:

```json
{"city": "Oslo", "days": 1}
{"days": 1.0, "city": "Oslo"}
```